Legal Builder Hub, a Claude marketplace plugin for finding, evaluating and installing community legal skills, names seven components under "What's included" in its listing. They are auto-updater, cold-start-interview, customize, disable, registry-browser, related-skills-surfacer and registry-sync. Between them they check for updates, interview the user and install a starter pack, adjust the user's profile, switch off installed skills, search registries, suggest relevant skills and periodically check registries for new ones.